`version` is the optional key of an agent reference, `{type: "agent", id, version?}`, in a Claude Managed Agents roster (beta), the list of agents a coordinator delegates to. Supplying it pins that exact version of the stored agent. Leaving it out pins whichever version is latest when the coordinator is saved. A bare ID string has no such key and references the latest version of the stored agent. In Python:

```python
reviewer.id,                                            # latest version
{"type": "agent", "id": test_writer.id, "version": 4},  # version 4
{"type": "agent", "id": test_writer.id},                # latest at coordinator save time
```